The Vertex example in the Anthropic Computer Use Demo authenticates with Google Cloud Application Default Credentials. It logs in with the command below and mounts the `application_default_credentials.json` file into the Docker container:

```bash
gcloud auth application-default login
```

Another route is available: setting the environment variable `GOOGLE_APPLICATION_CREDENTIALS` lets the demo use an arbitrary credential file. The demo's README refers readers to the Google Cloud Authentication documentation for details.